# Runbook: archiving sandbox workspaces on Kubernetes

**Scope.** Use this runbook for self-hosted Claude Managed Agents on Kubernetes to write each session's `/workspace` to its own `.tar` file. During a database restore, consider the sessions created since the backup. During a redeploy of 0.16.x or earlier, consider all sessions that ran after the upgrade, however old they are. Replace `cma` with the environment's namespace.

**Find the sandbox.** Run `kubectl -n cma get sandboxclaims` with custom columns for the label `anthropic.com/session-id`, for `.status.sandbox.name` and for `.metadata.creationTimestamp`. Set `$SANDBOX` to the `.status.sandbox.name` value. On Google Kubernetes Engine (GKE), query `sandboxes` and use the resource's name.

**Try the direct copy.**

```bash
kubectl -n cma exec "$SANDBOX" -c worker -- tar -C /workspace -cf - . > "$SANDBOX.tar"
```

**Fall back when no pod is found.** Install `jq`. The command below derives a temporary pod from the sandbox's pod template, attaches the claim `workspace-$SANDBOX` read-only, waits for Ready, copies the files and deletes the pod.

```bash
kubectl -n cma get sandbox "$SANDBOX" -o json | jq --arg volume "workspace-$SANDBOX" '{
  apiVersion: "v1", kind: "Pod", metadata: {name: ("copy-" + $volume)},
  spec: (.spec.podTemplate.spec | {
    runtimeClassName, nodeSelector, tolerations, imagePullSecrets, securityContext,
    automountServiceAccountToken: false, restartPolicy: "Never", terminationGracePeriodSeconds: 1,
    containers: [.containers[] | select(.name == "worker") | {
      name: "copy", image, resources, securityContext, command: ["sleep", "3600"],
      volumeMounts: [.volumeMounts[] | select(.mountPath == "/workspace") | .readOnly = true]}],
    volumes: [{name: "workspace", persistentVolumeClaim: {claimName: $volume, readOnly: true}}]})}' \
  | kubectl -n cma create -f - &&
  kubectl -n cma wait "pod/copy-workspace-$SANDBOX" --for=condition=Ready --timeout=5m &&
  kubectl -n cma exec "copy-workspace-$SANDBOX" -- tar -C /workspace -cf - . > "$SANDBOX.tar"
kubectl -n cma delete pod "copy-workspace-$SANDBOX"
```